SSH session connection handling in Claude Desktop's Code tab was improved in three ways in v1.21459.0 (2026-07-14). Messages stopped hanging after the computer wakes from sleep. Sessions became able to recover from repeated disconnects. A reconnecting indicator was added, and it appears while the connection to the SSH host is being restored.